Claude Models on Google Cloud (Google managed) matches the Claude API's dateless ID format, `claude-{name}-{major}[-{minor}]`, for the Claude 4.6 generation and later. It departs from the Claude API for earlier models, where the snapshot date is separated with `@` instead of a hyphen:

```text
claude-{name}-{major}-{minor}@{YYYYMMDD}
```

Claude Haiku 4.5 on this platform is therefore written `claude-haiku-4-5@20251001`.